**Q: My understanding is that everyone in Slack needs a paid Claude seat before they can tag Claude in a channel. Right?**

That's not the case. Claude Tag (Team and Enterprise plans) doesn't require each Slack user to hold a Claude seat for channel work. By default, anyone in the Slack workspace that is paired with your Claude organization can tag `@Claude` in a channel. If that's broader than you want, an Owner can narrow it to people in your Claude organization. On the Enterprise plan, the Owner can also limit it to specific roles. One-to-one DMs follow different rules: for a member with a connected Claude account, the DM runs on that account and has its own seat requirements.